When a robotics firm signs up to buy Claude access through a developer-tools marketplace, the marketplace wants Anthropic to treat that firm's traffic as distinct from its own. The onboarding code is in Python.

A Claude API user profile does this. Create it with the Anthropic Python SDK before the first request that uses its ID:

```python
client = anthropic.Anthropic()

profile = client.user_profiles.create(
    access_type="passthrough",
    external_user_details={"reference_id": "cust-8f2a1c", "country": "US"},
)

print(profile.id)
```

`passthrough` marks a company that buys API access from you. For a customer who uses your product, leave `access_type` out and the profile becomes `application`. `reference_id` is your own identifier, and `country` is the customer's country.

Save the returned `id` on the customer record, and have all service instances read it from there. Creation isn't idempotent, so instances that each create one would produce duplicates.